`reused_existing` is how the design-space-explore skill in Anthropic's Claude for Manufacturing plugin records, in the variant manifest, a CAD variant whose document already existed. Generation in this skill is idempotent. Before creating a variant, Claude looks for an existing document with the same name and the same parameter values, which a partial batch, a re-run, or a call that executed twice may have left. If one exists, Claude reuses it, records it with its reference, and never creates a second copy. Two documents for one variant would leave the manifest unable to say which is authoritative.